# Letter to a new project lead on Enterprise Frontier Safeguards

Welcome to the project. You are taking over our rollout of Enterprise Frontier Safeguards (EFS) on Claude Platform, and four things will shape your first week.

Start with the status. EFS is in beta. We use it under our agreement with Anthropic, meaning documents such as the Internal use only terms, the Commercial Terms of Service and the Service Specific Terms. Anthropic doesn't charge for EFS. Our cloud provider does bill us for storage, reads, writes and key operations, and for network transfer where it applies.

Next, hold off on the Claude Console until the plan is written, because several setup choices can't be reversed. The plan needs five answers:

1. Which workspaces will use EFS?
2. How is protected health information (PHI) kept out of EFS?
3. Which steps can be undone, and what else does each one change?
4. Where will the storage bucket be, and what will it cost?
5. Which people need to take part?

After the plan comes the setup itself, in five parts. Access is first, and cloud resources (buckets and encryption keys) are second. Turning EFS on for a workspace is third. A policy for new workspaces is the optional fourth part, and the fifth is checking the result.

Finally, the work continues after launch. Customer-owned storage, where the bucket is in our own cloud account, needs Anthropic Human Review to be off. With Human Review off, people at our organization must review Safety Cases, so please have those reviewers named before any workspace is switched on.